**Support reply: "We lost the ID of our mounted repository, and our services use several languages"**

Thanks for writing in about GitHub access in Claude Managed Agents (beta). You want to rotate the token of a GitHub repository mounted on an existing session, but nobody stored the identifier.

A mounted repository is a session resource, and updates address it by `id` (`ID` in C# and Go). That value comes back when the session is created. It is also available later from `GET /v1/sessions/{session_id}/resources`, so you can recover it.

Your Python, TypeScript and Ruby services reach that endpoint with `client.beta.sessions.resources.list()`. Go and C# capitalize each part: `client.Beta.Sessions.Resources.List()`. In Java and Rust every part is a method call, giving `client.beta().sessions().resources().list()`. PHP uses arrows: `$client->beta->sessions->resources->list()`. From a terminal, the CLI command is `ant beta:sessions:resources list`.

Here is the whole rotation in Python, where `client` is the SDK client and `session` is your existing session:

```python
listed = client.beta.sessions.resources.list(session.id)
repo_resource_id = listed.data[0].id
print(repo_resource_id)  # "sesrsc_01ABC..."

client.beta.sessions.resources.update(
    repo_resource_id,
    session_id=session.id,
    authorization_token="ghp_your_new_github_token",
)
```

The first call reads the ID of the first listed resource. The second passes that ID positionally, with `session_id` and `authorization_token` as keyword arguments.

Two points about the token itself may help. API responses do not echo `authorization_token`, so the listing does not reveal the old value. For the replacement, use a fine-grained personal access token with the minimum required permissions, and avoid tokens with broad access to your GitHub account.